Fergal Reid, VP of AI at Intercom, summed up the company's use of Claude in a customer case study: "With Claude, we're not just automating customer service—we're elevating it to truly human quality." He also described Intercom's approach to product development, saying, "We build product at the very boundary of what's possible." Intercom is a customer service platform, and it uses Claude to power Fin, its AI agent that answers customer support queries.